**One Claude command-line tool for a mixed team**

Sofia leads a small studio where designers use Macs, the build servers run Linux and two developers work on Windows. She wants everyone to send messages to Claude and upload files from a terminal with the same tool, without maintaining per-system scripts.

`ant`, the official CLI for the Claude Platform, runs on macOS, Linux or Windows, so it covers all three groups. It can be installed with Homebrew:

```sh
brew install anthropics/tap/ant
```

or with Go version 1.22 or later:

```sh
go install 'github.com/anthropics/anthropic-cli/v2/cmd/ant@latest'
```

After installing, each person logs in with a Claude Console account using `ant auth login`, or sets `ANTHROPIC_API_KEY` to a key from the Claude Console.